**Four mistaken assumptions about input tokens on the Claude API**

**"A simple image is a cheap image."** Vision inputs, both images and PDFs, are tokenized by pixel area at about one token per 28×28 patch. Resolution sets the price, whatever the picture contains. The remedy is to downscale beforehand to what the task requires. 1280×720 makes a safe default and holds an image near 1,200 tokens under the current formula, which should be confirmed in the Vision docs.

**"A cross-reference is a harmless way to shorten a search result."** When one search result repeats a passage under several sub-queries, it is tempting to replace later copies with "already shown above". Don't. The model may search again or drop facts that it needed. Print the passage a single time, tagged with the queries that returned it and with its citation label intact.

**"Claude has to see the output of every tool call."** In a chain of calls whose intermediate results don't matter, programmatic tool calling executes the calls from code and passes just the filtered result into context. On agentic search benchmarks its documentation reports 24% fewer input tokens and a higher score.

**"A prompt that worked on the old model will cost the same on the new one."** Text written for an older Claude model makes a newer one over-work. In Anthropic's support-desk evaluation, unaudited prompts moved to the newer model raised the cost per ticket noticeably while accuracy stayed the same. Once audited, the prompts were cheaper, and in one migration they were more accurate as well.